**Why would I need to migrate sandboxes at all? I haven't touched our self-hosted Claude Managed Agents release on GKE.**

The change comes from Google Kubernetes Engine, not from your release. The sandboxes depend on GKE's Agent Sandbox add-on, and GKE's automatic upgrades replace that add-on's `v1alpha1` API with `v1beta1`. Your sandboxes have to move to the newer API as well.

You need to migrate if either of two things still uses `v1alpha1`: the cluster itself, or any install of the sandbox Helm chart. One remaining `v1alpha1` result is enough, so check the stored versions of the cluster's sandbox resources and the chart install for each environment. The path you then follow depends on your GKE version.